**Version 13.10.0 of the Anthropic C# SDK: unescaped request bodies**

Version 13.10.0 of the Anthropic C# SDK (2026-11-17) stopped writing `+`, `<`, `>`, `&`, `'`, backticks and most non-ASCII text as `\uXXXX` escapes in request bodies. The goal was to allocate less memory for large image and PDF requests. The JSON kept the same meaning, but custom HTTP handlers began to see non-ASCII UTF-8 bytes. The raw JSON text that models and unions keep, returned by `GetRawText()`, changed in the same way, and `ToString()` did not change. Bodies that the SDK rewrites, such as requests through `AnthropicVertexClient`, stayed escaped in that release.